**How should my scoring code classify a Claude API reply that stopped because it ran into the token limit? Partial success? Retry?**

Count it as a failed attempt. The signal is the stop reason on the response:

```json
{"stop_reason": "max_tokens"}
```

That value means the output hit your `max_tokens` cap and was cut off mid-thought. Do not retry at the same cap. The model never sees `max_tokens`, so it has no way to fit its work under a limit it already exceeded.

If these failures show up in agentic work, review the cap itself. The usual setting is 64,000 with streaming, or up to the model's maximum output where one cut-off attempt is costly. A value recommended for your model in the Effort parameter documentation replaces the 64,000.